**Where a Claude Agent SDK session gets its configuration**

A session of the Claude Agent SDK draws its configuration from three places: settings files, environment variables, and the `options` object that your code supplies when the session starts.

The options object is the part that lives in your program. You hand it to `query()`, the function that runs the session. TypeScript calls its type `Options`, and Python calls it `ClaudeAgentOptions`. No field on it is required, so you set only the ones that you care about and leave the rest alone.

Settings files are the part that lives on disk. A file such as `.claude/settings.json` holds permission rules, hooks and other Claude Code configuration. An agent started with default options loads the same user, project and local settings files that the Claude Code CLI loads. A permission rule or hook written in those files for command-line work therefore reaches the SDK agent too, unless the options narrow which sources load.

Model selection involves all three places. The `model` option can select a model, and so can your settings or your environment. When none of them does, a new session starts on Claude Code's default model. To fix the choice in code, set `model` to either a model alias or a full model name:

```python
from claude_agent_sdk import ClaudeAgentOptions

options = ClaudeAgentOptions(model="claude-sonnet-5")
```

Developers set this field for two reasons. One is to pin a specific model, and the other is to choose a smaller model so that the agent runs faster and costs less.